The nightly email at a pet-insurance quoting service lists Claude token totals per day, and the dates arrive shuffled: the 17th, then the 3rd, then the 22nd. The developer suspects a paging bug.

Paging is fine. The Usage and Cost Analytics API, which is in beta, ranks rows by the `order_by` metric over the entire range and puts the biggest first. On the usage endpoint that metric defaults to `total_tokens`, so the busiest day leads. Adding `order=asc` alone would only put the quietest day on top. Calendar order takes two parameters together, `time_bucket_width` and `order_by=time`. The Python SDK sends the beta header `analytics-usage-cost-2026-08-24` itself:

```python
import anthropic

client = anthropic.Anthropic()

rows = client.beta.organization.analytics.usage.list(
    starting_at="2026-09-01T00:00:00Z",
    ending_at="2026-10-01T00:00:00Z",
    time_bucket_width="1d",
    order_by="time",
)

for row in rows:
    print(f"{row.starting_at}: {row.usage.total_tokens}")
```

The days now print from newest to oldest.